# The life of a cached prompt in the Claude API

Prompt caching in the Claude API can be studied as four stages.

**Setup.** The developer's handle on caching is `cache_control`. Its usage, the cache durations, the pricing benefits and implementation examples are at `https://platform.claude.com/docs/en/build-with-claude/prompt-caching.md`.

**Warming.** An application may fill the cache ahead of the requests that will use it, which is called pre-warming. Pre-warming does not accept everything. It rejects some things, and the prompt caching page lists them, so compare a planned warm-up request with that list before building on it.

**Reuse.** Two hazards appear once traffic flows. Certain changes invalidate the cache, and the timing of concurrent requests matters as well. Both are treated on the prompt caching page. Other features also interact with the cache. Fast mode is one: `https://platform.claude.com/docs/en/build-with-claude/fast-mode.md` describes its caching interaction, next to what it speeds up (output tokens per second versus time to first token) and which tokens its pricing applies to. A team that adds fast mode to a cached workload should also read there which models support it, which of them need a beta header, platform availability, access, rate limits, what it can't be combined with and the fallback pattern.

**A miss.** When a request fails to hit the cache, the reason can be looked up with cache diagnostics, the feature for finding out why a request missed. `https://platform.claude.com/docs/en/build-with-claude/cache-diagnostics.md` explains how to use it and names any beta header that it needs.